Every week, 5 million sermons are delivered around the world to 2 billion Christians, according to the founder of a company that uses Claude to turn sermons into content. He cited those numbers as the scale of impact for an ongoing partnership with Anthropic aimed at connecting pastors and congregations. The speaker was Michael Whittle, Founder and CEO of Pulpit AI, quoted in Anthropic's customer case study.